"Set benchmarks for the progress that matters to you" is a section of the Claude Academy course AI Fluency for Scientists (beta). It holds that new models come out often and that their public scores say little about one's own work. Learners get a repeatable way to measure whether AI is improving at the tasks they care about, and they decide in advance what they will do when it is. They leave with their own benchmark, which shows in minutes whether a new model is better at their work.